Deploying software updates quickly depends on confidence in those updates, and regression testing is how a team can earn it. With that testing in place, automated processes can deliver updates continuously to both IT and production infrastructure. A companion step is to investigate tools, whether open source software or third-party services, that assess whether vulnerable code is reachable. Anthropic offers both suggestions as a practical tip for handling a much higher volume of vulnerability reports in its article "Preparing your security program for AI-accelerated offense."